To time every Claude request, a customer-support dashboard wraps the network layer in a home-made class, `TracingTransport`, which subclasses `httpx.BaseTransport` and forwards calls to an inner `httpx.HTTPTransport()`. While upgrading the `anthropic` Python SDK to 1.x, the developer changes only the outer client to `httpx2` and considers the job done.

The middleware has to move as well. In 1.x the SDK runs on `httpx2`, the API-compatible fork of `httpx`, and a wrapper that still delegates to an old `httpx` transport hands the SDK old `httpx.Response` objects.

Four kinds of code get re-based. Subclasses become `class TracingTransport(httpx2.BaseTransport)`. The inner transport becomes `httpx2.HTTPTransport()`. Any `httpx.Auth` flow moves to `httpx2.Auth`. Type annotations on `event_hooks` callables, which receive `request` and `response` arguments, name the `httpx2` types.